`expression` and `timezone` are the two values inside the `schedule` object that control when a Claude Managed Agents (beta) scheduled deployment fires. The object's `type` is `"cron"`. `expression` is a cron string, and `timezone` is an IANA identifier such as `"America/New_York"`. Schedules can be as fine as one minute and no finer. This example asks for 8 PM on Fridays, New York time:

```json
"schedule": {
  "type": "cron",
  "expression": "0 20 * * 5",
  "timezone": "America/New_York"
}
```